A computer science student opens the Deal Desk starter app from Anthropic's Claude Managed Agents workshop and sees red error blocks across the screen. Nothing is broken. Each unfinished route handler already parses the request and ends with `return stub("TODO n", "...")`, which returns a 501, and the UI displays it as a red block naming the TODO to fill in. He adds code between the comment that sketches the SDK call and the stub line, so the stub can no longer be reached:

```ts
const page = await client.beta.sessions.list({ limit: 30 });   // ← your code
return Response.json(page.data);

return stub("TODO 1", "client.beta.sessions.list()");          // ← now unreachable
```

One route differs. For the stream route (TODO 5), `lib/sse.ts` holds the SSE plumbing and hands him a `write(event)` callback; he writes the loop and deletes the `throw`.